**Q: Enabled compaction expecting a discount on every Claude API session, and our brief sessions cost the same as before. Misconfigured?**

A: Probably not. Compaction is the server-side edit that summarizes a conversation and continues from the summary, and it pays only when a session runs long enough to need it. In the runs measured for Anthropic's platform docs, it took roughly a third off the bill on the long run and saved nothing on the short one, which matches what you see. Treat those figures as directional and validate on your own workload. The summary has a price as well: the summarization call is billed like any other request and shows under `usage.iterations`, so include it when you compare costs.